Once a message thread is in use on the Claude API, part of the request is held fixed for the conversation. The thread lets follow-up calls carry only new messages, and in exchange it conflicts with latency techniques that alter a setting partway through. Examples include a model router, a top-level change of effort or thinking, and an edit to `system` or `tools`. Any of these in an application should be compared with the thread's field rules.